**Q: Where's the file name in the Compliance API's artifact export event? I can't find it in the response.**

It isn't there. The `claude_artifact_exported` activity returned by `GET /v1/compliance/activities` does not record the file name, the artifact's title or its contents. The artifact is identified by its tagged ID, which you will find in the required string field `claude_artifact_id`.

A report built from this activity can say which artifact was exported by ID, and it can use other fields such as `export_format` for the format and `actor` for who was involved. It cannot show what the file was called or what was inside it.